# Diagnosis: A Stronger Orchestrator Barely Changed the Result

**What you see.** A Claude Managed Agents job fans a large codebase out to Claude Sonnet 5.5 subagents. You replace the Claude Opus 5.5 orchestrator, the agent that delegates the parts, with Claude Fable 5.2. Cost rises and the defect-finding score holds still.

**Whether this is expected.** It matches Anthropic's internal defect-search benchmark. There the orchestrator ran at `high` effort through multiagent orchestration (the `multiagent_20261001` type) and called one predefined subagent, at its model's default effort, once per corpus part, up to 25 at a time. Inline agents and dynamic workflows were off, and a closing session without subagents pulled the findings together. With Claude Sonnet 5.5 subagents, the three orchestrators finished close together:

| Orchestrator | Mean F1 | Mean cost per run |
| --- | --- | --- |
| Claude Opus 5.5 | 0.831 | $139 USD |
| Claude Fable 5.1 | 0.825 | $172 USD |
| Claude Fable 5.2 | 0.833 | $165 USD |

The 0.2-point edge of Claude Fable 5.2 over Claude Opus 5.5 has a 95% interval from 1.3 lower to 1.7 higher, and it cost 19% more.

**If you want the lower bill.** Return to the Claude Opus 5.5 orchestrator.

**If you want the higher score.** Test Claude Fable 5.2 without subagents, one session per part. In the benchmark, where Claude Fable 5.2 ran before its release, delegating to Claude Sonnet 5.5 left it 3.2 points under its solo score at `low`, 4.3 under at `medium`, and 7.5 under at `high`. Delegation saved 54%, 56%, and 71% against those runs, so going solo gives up that saving.

**Limit.** These results describe one fixed delegation pattern on one benchmark, with dynamic workflows disabled.